`workflow_run.error` carries `error` and `workflow_run_id` in Claude Managed Agents (beta), on sessions whose agent has dynamic workflows turned on. It reports either an error of a workflow run or a start that the server refused. If no run was created, the ID is `null`, which each SDK represents in its own way:

```text
python: None
ruby:   nil
java:   Optional.empty()
go:     ""
```

For a run that ends in error, this event precedes `workflow_run.status_ended` and holds the same error.